Elena must tell a client which of three software companies looks most attractive. Her hand-built comparison sheet shows a single year, so she cannot tell lasting growth from a spike.

Claude's competitive analysis presentation workflow compares companies within a sector to identify the most attractive investment opportunity, and it applies to any sector where comparable metrics exist. With the S&P Global integration enabled, she starts with a snapshot:

```
Using S&P Global, retrieve market cap, P/E ratios, revenue growth, and EBITDA margins for these 3 SaaS companies: CRM, NOW, and DOCU for the last fiscal year.
```

Then she adds trend data:

```
Also get their quarterly revenue for the last 8 quarters to analyze growth consistency.
```

The quarterly figures help distinguish sustainable growth from temporary momentum. S&P Global data may require a separate subscription or API key from that provider.